On Monday an equity analyst learns that she is picking up coverage of a company she has never followed. The firm's notes, data and documents on it are scattered, and she wants answers that she can trace back to where they came from.

In Claude Enterprise, as Anthropic's guide "The AI investment firm" describes it, teams ask questions across the firm's research, data, and documents and get answers with citations. The citations show her what each answer rests on. The guide names two requests that analysts make: asking Claude to get them up to speed on a name, and asking it to draft a first take. She can start with the first request to learn the company, then make the second to get an initial draft.